Whether a value says what was measured or how it was measured decides where it goes in the Allotrope Simple Model (ASM). For the "what", the Field Classification Guide of the instrument-data-to-allotrope skill in Anthropic's bio-research plugin lists six fields. A sample ID maps to `sample-identifier`, a name like "CHO Cell Culture Day 5" to `written-name`, a role such as "control sample role" or "unknown sample role" to `sample-role-type`, and a well position like "A1" to `location-identifier`. `batch-identifier` and `description` complete the set, and all of them belong in the `sample-document`.